Sorting residents' emails into "plumbing," "noise" or "parking" is the whole job of a property-management inbox tool, yet it pays Claude Opus 4.7 rates of $5 / $25 per million input / output tokens. Its developer wants cheaper candidates to test that won't reduce the size limits.

The two lowest-priced models in the current lineup qualify:

| Model | Price / MTok | Thinking | Reliable knowledge cutoff |
| :---- | :---- | :---- | :---- |
| Claude Haiku 5.5 | From $0.10 / $0.50 | Adaptive | June 2026 |
| Claude Sonnet 5.6 | $2 / $10 | Adaptive (always on) | October 2026 |

Each matches Claude Opus 4.7's 1M-token context window and 128K max output. Adaptive thinking lets the model decide how much to think, steered by the effort parameter. On the Claude API both default to `medium` effort, where Claude Opus 4.7 defaults to `high`. The Claude Haiku 5.5 figure is a starting price.